Validating the output is the application's own job when a CMEK organization calls a Claude Fable or Claude Mythos model through the Claude API. The request goes out without `output_config.format` and without `strict` on its tools. Those two settings turn on JSON outputs and strict tool use, jointly known as structured outputs, which that combination of organization and model family does not offer.